**Q: I'm writing my first Claude Code hook. How does my code get the event details, and how does it answer? Is it different if I use a web endpoint?**

The data is the same, and only the transport differs. A command hook, which is a shell command that Claude Code runs, receives the event's JSON on stdin. It communicates its result through exit codes, stdout, and stderr.

An HTTP hook, which is an endpoint that Claude Code calls, receives the same JSON as the body of a POST request. It communicates its result through the HTTP response body. Some input fields are common to hook events, such as `session_id` and `cwd`, and each event also has its own input schema and decision control options.